**I already have our CRM hooked up to Claude for battlecards. Is it worth connecting anything else?**

Yes, more sources make richer battlecards, the per-competitor reference sheets for sales reps. Alongside the CRM, which supplies sales data, connect Google Drive for competitive research documents and Slack for team discussions about competitor challenges. Claude looks for patterns across all three, so the cards carry more context.

Agreement between sources also shapes what gets priority. Suppose your Slack #sales channel mentions that DataGuard has implementation delays, and your CRM notes confirm it. Claude will emphasize that vulnerability in the DataGuard battlecard.